**Q: Need a paste-ready Python snippet: Bedrock project to EFS profile. How do I tell it worked?**

For Enterprise Frontier Safeguards (EFS) on Amazon Bedrock, use the Anthropic Python SDK's `client.post` with an Organization Admin's credential, because the SDK has no dedicated method for this beta endpoint:

```python
import os
import anthropic

client = anthropic.Anthropic()
profile_id = "uprof_011CZkZCu8hGbp5mYRQgUmz9"

link = client.post(
    f"/v1/user_profiles/{profile_id}/providers/aws/bedrock_workspaces",
    cast_to=object,
    body={
        "workspace_arn": "arn:aws:bedrock:us-east-1:123456789012:project/proj_abc123def456",
        "application_token": os.environ["APPLICATION_TOKEN"],
    },
    options={
        "headers": {"anthropic-beta": "user-profiles-bedrock-workspaces-2026-10-21"},
    },
)
print(link)
```

Swap in your end customer's user profile ID, and copy the project's ARN exactly as AWS returned it. `APPLICATION_TOKEN` holds the application token that you got for the project. When the link succeeds, the response carries an ID that begins with `bewo_`.